The Taokeh connector, which links Claude to one company in the Taokeh accounting software, leaves four kinds of action out of its tool set. It has no tool that posts to the ledger, no tool that changes a posted document, no tool that deletes anything and no tool that sends an email. Claude reads the books and files drafts, which a person approves in Taokeh.